An org-chart tool at a manufacturer should show which teams exist in the company's Claude Enterprise setup and who is on each. Today an administrator types the lists in by hand.

Three Compliance API endpoints cover this. List Compliance Groups returns a paginated list of groups, both role-based access control (RBAC) groups and those provisioned through SCIM (System for Cross-domain Identity Management):

```bash
curl --fail-with-body -sS -G \
  "https://api.anthropic.com/v1/compliance/groups" \
  -H "x-api-key: $ANTHROPIC_COMPLIANCE_ACCESS_KEY" \
  -H "anthropic-version: 2026-10-21"
```

Get Compliance Group retrieves a single group by ID. List Compliance Group Members, at `GET /v1/compliance/groups/{group_id}/members`, returns the people in one group, so the tool calls it for each ID from the first list.

The two list endpoints accept `limit` and `page` just as the organization users endpoint does, with `next_page` passed back unchanged as `page`. Listing and retrieving groups needs `read:compliance_org_data`, and listing members needs `read:compliance_user_data`.